Lifting the file-tool path limit with a single SDK option is no longer possible for a self-hosted Claude Managed Agents worker. Each extra directory that the file tools (`read`, `write`, `edit`, `glob`, `grep`) should reach is now named in `allowed_roots` on `AgentToolContext`. Code that still supplies the old `unrestricted_paths` option gets an error raised. The command-line worker is a separate case: `ant beta:worker poll` continues to list an `--unrestricted-paths` flag, which `ant beta:worker poll --help` describes.